**Q: Device trial, unanticipated adverse device effect: the investigator has 10 working days at most, correct?**

Correct, as the rule is cited in the device-protocol example text of the NIH/FDA protocol template in Anthropic's clinical-trial-protocol skill. Under 21 CFR 812.150(a)(1), an investigator must submit a report of any unanticipated adverse device effect occurring during an investigation to the sponsor and to the reviewing Institutional Review Board (IRB) "as soon as possible, but in no event later than 10 working days after the investigator first learns of the effect". The 10 working days are an outer limit, and the count begins when the investigator first learns of the effect.